Anthropic's Claude for government page features an unnamed testimonial about Alberta's government. Its central claim reads: "By using AI to find and fix vulnerabilities across our systems, we accomplished in hours what would have taken years." The speaker also says that Albertans trust their government with sensitive information and that protecting it is the government's responsibility.